**What does Cyera's AI leadership see as a big remaining challenge in its Claude rollout?**

Steve Klementowski, Cyera's VP of AI, pointed to the wide gap in experience among employees. At one end are reps who had never been in an agentic AI tool; many of them filled the first section of a full-day session run by Joe Tustin, Cyera's Principal Technologist for Applied AI. At the other end are AI engineers who, Klementowski said, "know ten times more than I can ever hope to know." He framed the problem as a question: "how do you let AI fluent employees run while also bringing along the earlier adopters?" He called it super hard and, at the time of the interview, expected it to remain one of Cyera's biggest challenges over the next few months.